The stream-before-send pattern fixes the order of two commands in Anthropic's `ant` CLI when a Claude Managed Agents session (beta) is watched live. First comes `ant beta:sessions:events stream`; second comes the kickoff, meaning the first message, posted with `ant beta:sessions:events send`. The order follows from how the stream works: it carries only events emitted after it opens. Anything the session emitted earlier never appears on that stream, so reversing the two steps can lose the opening events of the run.